A producer of online cooking classes has been handed a headerless dump of video frames by her developer and wants it as an MP4 file she can edit. The dump is a raw 720p YUV420 file captured from the Zoom Video SDK, meaning frames of 1280×720 pixels stored as one brightness plane and two color planes. The raw video capture example in the partner-built Zoom plugin of anthropics/knowledge-work-plugins shows the FFmpeg command that converts it:

```cmd
ffmpeg -video_size 1280x720 -pixel_format yuv420p -framerate 30 -f rawvideo -i video.yuv -c:v libx264 output.mp4
```

The options before `-i video.yuv` describe the input, since a raw YUV file has no headers to do that. The value in `-framerate 30` is an assumed frame rate. The result is written to `output.mp4` using `-c:v libx264`.